**Worked example: a new workspace with a customer-managed encryption key**

A team wants a fresh "Production" workspace in its Anthropic organization that uses its own AWS KMS key. Anthropic calls this a customer-managed encryption key (CMEK), and the Admin API represents it as an external key. The example uses the Python SDK.

First the workspace is created and a developer is added:

```python
ws = client.beta.organization.workspaces.create(name="Production")
client.beta.organization.workspaces.members.add(
    ws.id, user_id="user_...", workspace_role="workspace_developer"
)
```

The key then goes through three stages, in order: register, validate, attach.

```python
key = client.beta.organization.external_keys.create(
    display_name="prod-key", geo="us",
    provider_config={"type": "aws", "kms_arn": "arn:aws:kms:..."},
)
client.beta.organization.external_keys.validate(key.id)
client.beta.organization.workspaces.update(ws.id, external_key_id=key.id)
```

Registration supplies a display name, a `geo` value and a `provider_config` holding the provider type and the KMS key's ARN. Validation takes the `id` of the registered key. Attachment happens on the workspace side: it is a workspace update that sets `external_key_id`, which is why the last line calls `workspaces.update` and not a method on `external_keys`.

This sequence does not apply unchanged everywhere. On Claude Platform on AWS, CMEK setup goes through a different client, and the validate step does not exist. The `"type": "aws"` entry above describes the key's provider, which is a separate matter from running on that platform.